A translator-turned-developer has an agent that works through a long manuscript. She wants to trim the growing conversation but fears the agent will lose the terminology decisions it made along the way.

Two Claude API features cover the two halves of the problem. Context editing clears short-term content, meaning old thinking blocks (`clear_thinking_20251015`) and old tool results (`clear_tool_uses_20250919`), to save tokens. The memory tool (`memory_20250818`) keeps long-term notes in files under `/memories`. Those files stay intact when context is cleared, persist across sessions, and can still be queried by Claude.

She enables both on one `client.beta.messages.create` call in the Python SDK, using `tools`, `context_management` and `betas=["context-management-2025-06-27"]`. In the Claude Cookbook demo for Claude Sonnet 4.6 (May 22, 2025, both features in beta), thinking turns were cleared during a long review session and the memory file was still in place afterward.